**Skill covers several different processes. How to organize the files?**

Use the "menu" approach that Anthropic recommends in its November 19, 2025 guide "How to create Skills." It applies when a Claude skill covers multiple distinct processes or options. The skill's main file, `SKILL.md`, describes what is available and references a separate file for each process by relative path. Claude then reads only the file relevant to the user's task and leaves the others untouched for that conversation, which avoids bloating the context window.

The guide's docx example skill links files this way, with `docx-js.md` for creating Word documents and `ooxml.md` for editing them:

```markdown
[`docx-js.md`](docx-js.md)
[`ooxml.md`](ooxml.md)
```